**I run paid search for a small company, and I'm guessing PaidSync.ai's Google Ads and Meta Ads Skills plugin for Claude just reviews accounts and doesn't help build anything. Right?**

That belief is mistaken. According to its Claude marketplace listing, Google Ads and Meta Ads Skills by PaidSync.ai includes a full Search campaign build among the areas it covers, along with ad copy and location campaigns. On the review side, PaidSync.ai names account audits, wasted spend, search terms and negatives, budget pacing and agency weekly checks. Several measurement topics appear as well: conversion tracking, call and offline conversions, and cookie consent loss. The listing sums up the scope of the skills as "audit, fix and build."